**Why conversation text stays out of Claude for M365 traces sent to Anthropic**

Conversation text, document contents, file names, and the names of an organization's connectors and their tools are absent from the traces and logs that Claude for M365 sends to Anthropic. Metrics get the reverse treatment: listed fields, file names and connector names among them, are taken out before sending. For traces and logs, only approved fields survive and all others are dropped, a mechanism called the allowlist filter.